**Apply** on the Verification Portal's **Enterprise Frontier Safeguards** card sends you to the application for the feature. Enterprise Frontier Safeguards (EFS), in beta on Claude Platform on AWS, goes only to eligible organizations, so an organization that Anthropic hasn't approved has to apply first. The opposite case needs less work: if your Anthropic account team has already given your organization access, you can skip the step of accepting the terms.